# How to page through every project with the Compliance API

The List projects endpoint of Claude's Compliance API returns project metadata one page at a time, sorted by `created_at` from earliest to latest. These steps retrieve the full list.

**1. Send the first request.**

```bash
curl https://api.anthropic.com/v1/compliance/apps/projects \
    -H 'anthropic-version: 2026-10-21' \
    -H "Authorization: Bearer $ANTHROPIC_COMPLIANCE_API_KEY"
```

The endpoint's listed headers are `anthropic-version`, a string, and `x-api-key`, an optional string. The call above passes the key as a bearer token in `Authorization`.

**2. Choose a page size.** The `limit` query parameter caps the number of results. It defaults to 20 and accepts values from 1 to 100.

**3. Read the three top-level fields.** `data` holds the projects, `has_more` says whether further records exist, and `next_page` is either a token string or null.

**4. Send the token back as `page`.** With the value of `next_page` stored in `$NEXT_PAGE`:

```bash
curl -G https://api.anthropic.com/v1/compliance/apps/projects \
    -H 'anthropic-version: 2026-10-21' \
    -H "Authorization: Bearer $ANTHROPIC_COMPLIANCE_API_KEY" \
    --data-urlencode 'limit=100' \
    --data-urlencode "page=$NEXT_PAGE"
```

Pass the token exactly as received. It is opaque, and its format may change without notice, so a client should not decode or interpret it.

**5. Stop on `has_more`, not on the item count.** A page from `GET /v1/compliance/apps/projects` can contain fewer than `limit` projects, or an empty `data` array, while `has_more` is still true. Continue requesting pages until `has_more` is false.